**Long-running commands in Claude Code 2.1.349**

Some shell commands that Claude Code runs take a long time or simply wait. Claude Code can move such a command to the background, and version 2.1.349 revised several rules about background work.

The first rule concerns `sleep`. A command with a long `sleep` now runs instead of being blocked, and this holds on every provider. It moves to the background at one of two moments: when it reaches its timeout, or when you send a message. The move has a side effect for `PostToolUse` hooks, which get little or no output from a command with `sleep` that has gone to the background. Setting `CLAUDE_CODE_DISABLE_BACKGROUND_TASKS=1` avoids that, at the price of turning off all background tasks.

Two further improvements deal with background commands that are cut short. In cloud, `-p` and Agent SDK sessions, a background command that reaches its two-hour limit need not end the work, because Claude can now keep waiting for a long job or resume it. When a background command is stopped because memory runs low, Claude can now restart it, either to keep waiting for something or to resume a job.

Background tasks can also start turns on their own. After 8 turns in a row started that way, prompt suggestions appear less often in cloud sessions, the desktop app and VS Code. The stated aim is to save usage until you're back.